An estimator reviewing a draft quote finds a cost line he doesn't recognize. It wasn't printed on anything the customer sent, so something must have calculated it, and he wants to trace the number back before he signs off.

In the Claude for Manufacturing plugin (repository anthropics/claude-plugins-official), skills pass data to one another through handoff contracts, each defining what one skill emits and another reads. Rule 6 of those contracts says every derived field carries its provenance. A derived field is anything the producing skill worked out rather than read, and provenance is the record of where it came from: which file, which page, which record, which prior job. A cost line that the producer inferred from an earlier job therefore arrives with that job identified, which gives the estimator a specific place to check.